For a beekeeping cooperative's member portal, a developer is adding a history tab that shows past attempts of the weekly hive-report agent. Having seen `/pause` and `/run` hang off the job's URL, she assumes the history is nested there too.

Claude Managed Agents (beta) places it elsewhere. The job is a scheduled deployment, its trigger attempts are `deployment_run` records, and those records are read from the top-level path `/v1/deployment_runs`:

```
GET /v1/deployment_runs?deployment_id=...
GET /v1/deployment_runs/{deployment_run_id}
```

The first request, ListDeploymentRuns, picks the deployment through the `deployment_id` query parameter and returns paginated results, which fits the tab's list view. The second, GetDeploymentRun, takes one run's `drun_` ID in the path, which fits a detail view. Deployment IDs start with `depl_`, so the prefixes show which value belongs where. Both requests need `anthropic-beta: managed-agents-2026-04-01`.